# Troubleshooting: disconnections and failed calls during an MCP tunnel leak response

These entries cover symptoms that can appear on a Claude Enterprise MCP tunnel while a team responds to a leaked setup token or connect token.

## A cluster or host disconnected after the revoke

This is expected when the token was a connect token. An Owner revokes a token by matching its partial **Token** value under **Setup tokens** or **Connect tokens** on the tunnel's page and choosing **Revoke** from its three-dot menu. Each cluster or host using that connect token stays disconnected until it is given a new one.

## A certificate authority you didn't add is still active

Revoking a setup token doesn't remove a certificate authority (CA) that its holder added. Up to the moment of the revoke, the holder can both add and revoke CAs, and an added CA remains active afterwards. The certificate and token check exists to catch this: the engineer lists the CAs that belong on the tunnel, and the Owner compares the list with **Certificates**.

## Requests fail on an install

Check whether the CA that the install uses was revoked. Revocation makes requests fail immediately on every install still relying on that CA, and the failure lasts until an Owner adds the CA again or you replace it. Adding it again is ruled out whenever its key could be exposed.

In the leak check, an unknown certificate or token takes priority and leads to the compromised MCP tunnel response. If nothing unknown turns up and your CA was revoked, calls keep failing until the CA is replaced. The order of repair depends on what leaked. For a connect token leak, new connect tokens are deployed first, and the engineer follows the revoked-CA procedure afterwards.